**Google Drive API v3: base URL and headers**

The Google Drive API v3 endpoint reference, part of the google-drive-api skill in the google-drive plugin of the anthropics/claude-tag-plugins repository, sends requests to `https://www.googleapis.com/drive/v3/`. Content uploads go to `/upload/drive/v3/` instead. Each request carries an `Authorization` header with a bearer token, which the reference writes as `${GOOGLE_ACCESS_TOKEN}`. A request that has a JSON body also sets its content type:

```
Authorization: Bearer ${GOOGLE_ACCESS_TOKEN}
Content-Type: application/json          # on any request with a JSON body
```